Five solved complexes at 0.6–2.5 Å (Cao et al., Nature 2022), two co-crystals at 0.8 and 2.0 Å backbone deviation (Gainza et al., Nature 2023) and the BindCraft BBF-14 complex at 1.7 Å (Pacesa et al. 2025) show how closely experimental structures of de novo binders match their design models. Bennett et al. (2023) found that AlphaFold2, given a target template and an initial guess, recovered 5/5 previously solved minibinder complexes to about 1–2 Å. From such results the binder-gauntlet thresholds reference takes ≈ 1–2 Å as its convention for binder RMSD between predicted complex and design.